**Q: My MCP app widget needs more data after it loads. I figure it can fetch from any API the way a normal web page would?**

It can't. A widget is the UI that an MCP app renders in an iframe in the chat, and that iframe's Content Security Policy (CSP) prevents network calls to arbitrary origins. The `build-mcp-app` skill in the `mcp-server-dev` plugin says to route such calls through `callServerTool`.

That method belongs to the `App` class from `@modelcontextprotocol/ext-apps` and has the form `app.callServerTool({name, arguments})`. It runs from widget to server and calls another tool on the widget's own MCP server, so the way to get the extra data is to expose it as a tool there and call that tool from the widget.